**Glossary: four terms for reading a Claude API eval harness**

An eval harness, or runner, is the code that sends test cases to a Claude model, grades the responses and records them. A *rep* is one repeated trial of a case, so each result belongs to a `(case, rep)` pair.

**Conflation.** A non-model artifact is recorded in the same column as genuine model results. An infra error, a truncated response, a broken tool or a retry delay then gets read as something the model did. Among faults in the code around the model call, this is the central one.

**Errors sidecar.** The file `errors.jsonl` holds attempts that never produced scorable output. Each entry carries a failure class: harness/serving error, timeout or served-model mismatch (the responding model was not the one requested). These attempts stay out of `results.jsonl`, because there they would fill the `(case, rep)` slot, block a resumed run, and count plumbing as a model failure.

**`status: truncated`.** A results row gets this marker when the response hit `max_tokens`. The clipped answer is counted and displayed, but it is not averaged in as wrong. Truncation is easily mistaken for the model choosing to stop. To see whether any case is at risk, compare the longest prompt and the longest plausible correct answer with the configured context window and `max_tokens`.

**Scaffold limitation.** Some weaknesses in the setup around the model look like capability gaps from outside: a missing tool, a tight step budget, a retry policy that gives up early, or a template that drops context. Where practical, vary the scaffold while the model stays fixed, or vary the model while the scaffold stays fixed, to learn which layer produced the low score.